A logistics consultancy uses Claude in two ways: a route-summary tool on Claude Platform, and Claude Enterprise for its staff. Its platform engineer wants both covered by a key the company controls and expects an identical setup step for each.

Customer-managed encryption keys (CMEK), which keep the key in the company's key management service (KMS), apply at a different level in each product. On Claude Platform, the engineer attaches the key to a workspace. On Claude Enterprise, the key is added to the organization.

Two points hold for both. The key protects data written after it takes effect, so the engineer records when that happens. The step is also permanent, since the key can't be removed or replaced afterward. On Claude Platform there is one more effect: attaching locks the workspace's data retention setting.